**Starting a group to discuss an MCP problem**

Anyone who wants a new Model Context Protocol (MCP) group for identifying and discussing a problem is proposing an interest group. The proposal gets reviewed by a Core Maintainer, and sponsorship is needed for both the group and the Facilitators who will lead it, just as for a working group. To begin, go to the MCP Discord (discord.gg/modelcontextprotocol), open `#wg-ig-group-creation`, and fill out the creation template.